**How to choose a model for sales writing: Apollo's method**

Apollo, a sales engagement platform, selected Claude through an evaluation recounted in Anthropic's customer story about the company. A team facing a similar choice can follow the same outline.

1. **Decide what the model is for.** Tyler Phillips, AI Product Lead at Apollo, said large language models opened three possibilities for Apollo: a better underlying data layer for lead discovery, smarter prospect research, and fundamentally higher-quality sales messaging. The test he designed was about finding the best writing model for the platform.

2. **Fix the criteria.** Phillips used four metrics: accuracy, clarity, relevance and tone.

3. **Run the test blind.** "We conducted a blind test," Phillips said, and preference was measured among Apollo users.

4. **Weigh cost against the result.** Apollo had initial concerns about cost because of its high messaging volume. The outcome was decisive anyway: Claude 3.5 Haiku reached a 76% preference rate.

5. **Assign the winner a defined role.** Claude 3.5 Haiku became Apollo's AI Copywriter model. As the story described it, the model generated all AI-driven outbound messages, whether a personalized email or a follow-up sequence, and fitted the copy to each prospect's industry, role and interests.

6. **Measure what happens in the field.** Apollo looked at meetings booked. "Sales reps using Claude power-up messaging book 1.35x more meetings than reps using traditional email methods," Phillips reported. Anthropic's story listed a 35% boost in meeting bookings for Claude-powered messaging.